**Q: I've been on Claude Fable 5 for a while. What replaced it, does it cost more, and what is this Mythos model I keep seeing mentioned?**

Claude Fable 5.1 (`claude-fable-5-1`) succeeded Claude Fable 5 on September 1, 2026. It is meant for long-running agentic coding, knowledge work, and research. Claude Mythos 5.1 (`claude-mythos-5-1`) launched the same day for Project Glasswing participants.

The base price did not go up: both models cost $10 / $50 USD per million tokens (MTok), matching Claude Fable 5. They also share their main specifications, with a 1M token context window by default, a maximum output of 128k tokens, and adaptive thinking that is always on.